Subtitle jobs at a film-festival platform receive identity tokens valid for 90 minutes, and Anthropic refuses them. The developer raised the only duration field in view to `5400`, and the refusals continued.

Workload Identity Federation, which trades an identity provider's JWT for a short-lived Anthropic access token, has two independent lifetime settings:

| Setting | Allowed values | Default |
| --- | --- | --- |
| Resource field `token_lifetime_seconds` | Integer from `60` to `86400`; other values are rejected at request time | `3600` |
| Issuer's maximum for the incoming JWT's `exp` minus `iat` | Configurable for each issuer in the Claude Console | 1 hour |

The developer changed the first, but a 90-minute JWT exceeds the second. There are two fixes: raise that issuer's maximum in the Claude Console, or have the identity provider issue JWTs that last an hour or less.